To negotiate an off-standard but workable clause, a legal team can use wording that restores its standard position, a second position to retreat to if the counterparty resists, and a comparison of the business impact of accepting the term unchanged against bargaining over it. Those three items are what Claude is instructed to supply for every clause rated YELLOW (Negotiate) under `/review-contract`, a skill in the Legal plugin of Anthropic's knowledge-work-plugins repository. Qualified legal professionals should review the analysis before anyone relies on it.